"If a second model points the way, our agent will waste fewer steps, and the advice will pay for itself." That was the pitch from a developer maintaining a coding agent for a podcast-hosting service. The arrangement is an advisor pairing on Claude Platform, in which an executor model does the task and consults an advisor model.

For a Claude Opus 5.5 executor at `high` effort with a Claude Fable 5.1 advisor, Anthropic's internal agentic-coding benchmark does not support the pitch. The executor's own spend was $1.36 USD per attempt, against $1.38 USD for Claude Opus 5.5 working alone at `high`. Almost nothing was saved, and the consultations cost $1.55 USD per attempt. The developer should budget the advice as an added expense and justify it by accuracy: the pairing scored 90.1%, compared with 88.4% alone at `high`.